**Q: Besides the message history, what state does my hand-rolled Claude API loop need to carry between requests when Claude is running code on the server?**

Carry the container ID. A container is the sandbox where server-side code execution runs and stores its files. As soon as any response includes a `container`, save its `container.id` and pass the most recent one as the `container` parameter on every request after that, including the requests that resume a turn stopped with `pause_turn`. If you leave it out, the resumed turn starts in a new container, and any files written before the pause are gone.

```python
response = client.messages.create(
    model="claude-opus-5-6", max_tokens=16000, messages=messages, tools=tools,
    container=last_container_id,  # the last container.id received
)
```